Kwame has collected many skills in Claude Code. One deploys his site and should run only when he asks for it, another is obsolete, and a third has a description far longer than it needs. He has been moving folders in and out of place to manage them.

The `skillOverrides` setting handles all three cases, and Claude Code 2.1.129 (May 6, 2026) was the release that made it work. It has a value for each need:

- `off` hides a skill from the model and from the `/` menu.
- `user-invocable-only` hides it from the model only, so it stays in `/`.
- `name-only` collapses its description.

Kwame picks `user-invocable-only` for the deploy skill, `off` for the obsolete one, and `name-only` for the wordy one.